**Why part of a Claude plugin may work in one app and not another**

The same plugin folder can behave differently depending on the Claude app it's installed in, because the apps don't all load the same component types. Skills and commands load in chat, Cowork, and Claude Code. Agents and hooks load in Cowork and Claude Code, while chat silently skips them unless the conversation uses the unified Claude experience that merges chat and Cowork. Of the three surfaces, the one with the widest range of supported plugin component types is Claude Code.